Group names load correctly in a hotel chain's nightly sync with Claude Enterprise, and so do roles and settings. As soon as the sync asks who is inside a group, the request is refused. The developer suspects a wrong URL.

The cause is the scope on the Compliance Access Key. The organization directory and settings endpoints of the Compliance API are split between two scopes:

- `read:compliance_org_data` is the required scope in general, covering calls such as listing organizations or reading effective settings.
- `read:compliance_user_data` is required instead for the user, user-preference, and group-member endpoints.

His key carries only the first scope, so everything about organizational structure succeeds and the group-member call does not. A sync that reads both the structure and the people in it needs a Compliance Access Key created with both scopes.